**Developer API key: the fallback credential**

A Developer API key is the Claude Platform credential for situations that the other two methods do not cover, such as a tool that needs a key. Those other methods depend on where the code runs. Signing in with the CLI suits a developer's own machine. Workload Identity Federation suits CI and servers that have an identity provider. The key is used where neither of them works.